**Seeing where the work could end up**

An architect named Oluwaseun has been asked to collapse a router and its specialists into one agent. Before planning, he wants to look at a finished version so that he knows what the result might resemble.

Anthropic's single-agent-loop-kit provides one in its support-desk example. The `single_loop/` directory holds the same support agent as the starting system in `app/`, built as a single loop. In the kit's terms, that means one agent loop that loads skills and tools on demand, in place of a router in front of subagents. The example describes `single_loop/` as one end state. The kit does not assume that a single loop always wins: it measures, and it keeps subagents that earn their own context, calling them as tools. Oluwaseun can compare `app/` with `single_loop/` to see the same agent in both shapes.